`errors.As` plus a `switch` on `StatusCode` is the error-handling pattern for the Claude API Go SDK. `errors.As` unwraps the `err` returned by a call into an `*anthropic.Error`, the SDK's one type for non-2xx responses, and the switch picks a branch by HTTP status. A 429 is normally retried after backing off, but a 429 caused by a monthly spend cap is not retryable.

```go
_, err := client.Messages.New(ctx, params)
if err != nil {
    var apierr *anthropic.Error
    if errors.As(err, &apierr) {
        switch apierr.StatusCode {
        case 404:
            // bad model ID or resource
        case 429:
            // back off and retry
        default:
            // other API error
        }
    }
}
```